**Q: If I set both Claude Opus 5.5 and Claude Fable 5.2 to `medium` effort, how do their costs compare for a coding agent?**

Claude Opus 5.5 was the cheaper of the two. On Anthropic's internal agentic-coding benchmark of 370 repository tasks, an attempt with Claude Opus 5.5 at `medium` cost $0.84 USD, less than two thirds of what an attempt with Claude Fable 5.2 at `medium` cost. The Claude Fable 5.2 number comes from a single run, whereas Claude Opus 5.5 had five attempts per task. Note that `medium` is the default effort only for Claude Opus 5.5; Claude Fable 5.2 defaults to `high` on the Messages API.